A data lead at an education nonprofit has messy enrollment records, an aging internal system, and an idea for a new service for teachers. Anthropic's Claude for Nonprofits page points to two products. For the records and the old system, it names Claude Code, the coding tool that it says developers at Code the Dream and Direct Relief use. Nonprofits with data and tech teams can use Claude Code to clean up datasets, update older systems or build dashboards. For the new service, it names the Claude Platform, on which nonprofits can build new tools and services for the people they serve. Anthropic's examples are a curriculum coach for teachers and round-the-clock support for patients.